When a workplace harassment, discrimination or retaliation allegation is investigated, what the complainant and respondent say points to further evidence: witnesses to interview are identified from their accounts, and calendar records are sought for meetings or events that accounts mention. Other sources to gather include the parties' email and messages for the relevant date range, the respondent's performance history, prior complaints and prior discipline, earlier complaints against the respondent in the HR system, and comparator data, meaning how similar situations were handled. These items belong to the HR sources checklist in the internal-investigation skill of the employment-legal plugin, in Anthropic's claude-for-legal repository.